A pull request at a subtitle-translation agency proposes trimming what looks like a duplicate block in every role that Anthropic uses to reach the agency's bucket. The block is not a duplicate. In the CloudFormation template for a customer-held Amazon S3 bucket with Claude Platform's Enterprise Frontier Safeguards (EFS), the ingest, read, maintenance, media-erasure and verify roles each carry a second trust statement that grants a different action, `sts:SetSourceIdentity`. The ingest role's version reads:

```yaml
- Sid: AnthropicRolesNameTheirPurpose
  Effect: Allow
  Principal: {"AWS": "arn:aws:iam::804820989669:root"}
  Action: sts:SetSourceIdentity
  Condition:
    StringEquals:
      aws:PrincipalOrgID: o-xxxxxxxxxx
      sts:SourceIdentity: [anthropic-efs-ingest]
    ArnLike: {"aws:PrincipalArn": "arn:aws:iam::804820989669:role/anthropic-storage-broker-*"}
```

A source identity is the purpose label on a session. Only `anthropic-storage-broker-*` roles in account `804820989669`, inside Anthropic's AWS organization (shown here as the placeholder `o-xxxxxxxxxx`), may set one, and only from that role's own list. The pull request should be closed, because the roles and their policies must not be edited after deployment.